# Design note: when a streamed Claude reply may be saved as finished

**Problem.** A writing tool streams drafts from the Claude API through workers in five languages. A draft is marked finished only if the whole stream arrived, so each worker has to recognize two failures: a connection that drops in mid-stream and a client timeout, where the Anthropic SDK stopped waiting.

**Signals by SDK.**

| SDK | Mid-stream drop | Client timeout |
| --- | --- | --- |
| Java | `AnthropicIoException` | `AnthropicIoException` |
| Ruby | `APIConnectionError` | `APITimeoutError` |
| Rust | `StreamError::Connection(error)` | `CallError::Timeout(error)`, or `StreamError::Timeout(error)` in mid-stream |
| Go | non-`nil` `err` that isn't a `*anthropic.Error` | the same |
| PHP | the HTTP client's own exception, or none | `APIConnectionException` |

**Decision 1: PHP workers look for `message_stop`.** If the server closes the connection in mid-stream, a PHP stream simply ends and raises nothing. The worker therefore saves a draft as finished only after a `message_stop` event. With Guzzle 7, a connection reset raises PHP's `\RuntimeException`, which needs its own handler because `APIException` doesn't cover a dropped stream.

**Decision 2: timeouts get a separate label only in Ruby and Rust.** Java, PHP and Go group a timeout with connection failures, so those workers report one "network" label. Ruby rescues `APITimeoutError` before `APIConnectionError`, which also includes timeouts.

**Decision 3: Java workers end on `AnthropicException`.** `SseException` sees only error events in the stream. `AnthropicServiceException` adds every error response but still misses network trouble. `AnthropicException` covers those cases as well as the connection failures, timeouts and drops of `AnthropicIoException`, so it is the final handler that marks a draft incomplete.